**Capitec's auditors and the log systems**

Capitec, a South African bank serving over 26 million clients, lets its auditors reach log data through Claude. According to Anthropic's customer story on the bank, auditors now query Capitec's log systems through Claude themselves rather than waiting for an engineer to find the file. Audits were among the tasks that had weighed on engineering: Group CIO Andrew Baker said that audits, support, uptime and similar questions had taken seventy percent of the team's time.